**Counting what a museum exhibit researcher can already do**

A curator's developer wants an agent that looks up background on artifacts, searches old catalog files and drafts wall labels. She has sketched eight helper functions to build. Claude Managed Agents (beta, header `managed-agents-2026-04-01`) ships those abilities as a built-in toolset, so a single item in the `tools` list at agent creation replaces the sketch:

```json
{"type": "agent_toolset_20260401"}
```

With that entry, all eight built-in tools are on by default: `bash`, `read`, `write`, `edit`, `glob`, `grep`, `web_fetch` and `web_search`. Claude uses them autonomously within a session. The platform matters for the online research, though. Amazon Bedrock does not offer the web fetch and web search tools, so an agent running there would not have those two.